# Worked example: tracing a TypeScript worker in a Managed Agents self-hosted sandbox

A team runs Claude Managed Agents with a self-hosted sandbox and wants a span for each tool execution. API tracing shows the session but not the tools that the sandbox runs.

**Finding the right emitter.** Because their own sandbox executes the tools, the Anthropic SDK supplies the tool spans. The TypeScript SDK's environment worker, like those in Python and Go, emits spans for the tools it runs and the requests it sends. The team adds OpenTelemetry tracing to the worker's process.

**First obstacle: an import error.** Loading `@opentelemetry/exporter-trace-otlp-http` fails with "Named export 'SeverityNumber' not found". The project uses `@opentelemetry/sdk-trace-node`, which doesn't allow the newer `@opentelemetry/api` that the exporter needs from version 0.300.0. An earlier exporter would solve it (`npm install @opentelemetry/exporter-trace-otlp-http@"<0.300"`). The team prefers the latest one, so they replace `@opentelemetry/sdk-trace-node` with `@opentelemetry/api`, `@opentelemetry/sdk-trace`, `@opentelemetry/context-async-hooks`, and `@opentelemetry/core`, and set up the tracer provider again.

**Second obstacle: no spans.** They go through the standard checks. The SDK is current (`npm install @anthropic-ai/sdk@latest`), and `ANTHROPIC_OPEN_TELEMETRY` isn't `false`. The tracer provider, which creates spans and passes them to the exporter, is registered too late, so they move registration ahead of the first call.

**Third obstacle: the network.** The sandbox blocks traffic to their OpenTelemetry Collector. They allow it. A setup that exports directly needs access to the observability platform instead.

**Result.** Every work item shows up as one `anthropic.environment.work` span holding tool and request spans. For requests that deliver a tool result, the API span sits under the SDK span.